An agent running on Sonnet or Haiku may meet a decision that it can't reasonably solve alone. In a design that Anthropic set out in April 2026, that model, called the executor, turns to Opus at such a point. Opus looks at the shared context and answers with one of three things: a plan, a correction or a stop signal. Calling tools, reading results and iterating remain the executor's job from start to finish, because the advising model makes no tool calls and writes nothing for the user. Anthropic, which tested the design with Opus 4.6 advising Sonnet 4.6 and Haiku 4.5, names it the advisor strategy.